**`CreateMessageResult` strings under SEP-1577**

`CreateMessageResult`, the result of a Model Context Protocol (MCP) `sampling/createMessage` request, had underspecified strings that the proposal SEP-1577 (created 2025-09-30) tightened. `role` is `"assistant"`. `stopReason` lists explicit enum values and also accepts an open string for compatibility. These are the values as accepted in SEP-1577, and the current MCP specification is authoritative if it differs.

```typescript
stopReason: "endTurn" | "stopSequence" | "toolUse" | "maxToken" | string
role: "assistant"
```